Claude Sonnet 4.6 has a base price of $3 per million input tokens and $15 per million output tokens, written as $3 / MTok and $15 / MTok, where MTok means one million tokens. Requests sent through the Batch API receive a 50% discount, and that discount covers input tokens and output tokens alike.